**Got `connector_unavailable` when approving a connector request. Should I ask an owner to turn it on in claude.ai?**

That won't work for this error. Approve Connector Request in the Claude Admin API returns `400` with `connector_unavailable` when the organization has no Connector for the directory listing and the connector cannot be enabled in claude.ai either. For example, the connector directory may no longer list it or may not offer it to your organization. This differs from `connector_requires_setup`, `connector_previously_removed` and `legal_attestation_required`, where an owner in claude.ai can finish the job. For `connector_unavailable`, deny the Connector Request so that the members waiting on it get an answer. The endpoint belongs to the Connectors API, in beta for Claude Enterprise organizations only.